**`screenshot` and `zoom` images and size limits**

`screenshot` and `zoom` results of the browser use tool (`browser_toolset_20260801`) are never downscaled by the Claude API. An image is rejected when it exceeds the model's image size limits, or the stricter per-image limit that takes effect once a request holds more than 20 images. Your application resizes the image before returning it. It then converts Claude's coordinates back by the inverse of the resize factor before dispatching them, as in this Python fragment:

```python
factor = 0.5  # image was shrunk to half size
x = round(target["x"] / factor)
y = round(target["y"] / factor)
```